**Which permission does my service account need to call Claude through Google Cloud? I mean the Anthropic managed offering.**

Grant it `roles/claude.user` on the Google Cloud project. Claude Models on Google Cloud (Anthropic managed) is the Anthropic-operated Claude API reached through a Google Cloud project, and Google Cloud IAM controls who may use it. The requirement follows whichever identity actually makes the calls: your own account after `gcloud auth application-default login`, the service account attached to a workload on Google Cloud, or the identity in a key file. Don't look among Google's own Vertex AI roles, because those belong to the separate Google-operated offering. This platform's roles are `roles/claude.admin`, `roles/claude.user` and `roles/claude.viewer`, and `roles/claude.user` is the one for making calls.